**Why a one-sentence answer arrives in several pieces**

Developers who enable citations on a Claude Messages API request will see a single sentence spread over multiple entries of the response's `content`. "According to the document, the grass is green and the sky is blue" can come back as four `text` blocks: the lead-in, the first claim, the word " and ", and the second claim. The split lets each supported claim hold its own references. The lead-in and " and " are plain text blocks, while the two claim blocks each include a `citations` list.